Three tiers give a product review its shape: diagnostic L2 metrics for drilling down, six areas of L1 health indicators above them (acquisition, activation, engagement, retention, revenue, satisfaction), and at the summit one North Star metric expressing the core value users receive. A user who has no such arrangement yet is to be helped by Claude to pick the North Star and key L1 metrics before the work goes on. The scheme belongs to the metrics-review skill in Anthropic's Product Management plugin.